**Q: Claude Tag API: bad ID, sometimes 400, sometimes 404. Why?**

The two codes mark different problems in the Claude Tag API (beta, Claude Enterprise organizations only). A `400` means the `id` isn't a valid identifier of the kind expected. A `404` means the identifier is valid but doesn't point to something available in that context.

For a channel or workspace ID, the `404` comes when it names none of your organization's channels or workspaces. For a credential ID (`apc_`) or a domain entry ID (`apr_`), it comes when the Bundle named in the path doesn't hold that item. With those two, check `{bundle_id}` as well as the item's own ID.